Two wishes reach the administrator of a recycling-route company's self-hosted Claude Managed Agents server: terminal logins should yield tokens meant for this server, and developers would like to stop signing in again each time a token expires. One field in the identity provider's issuer entry, `login_scopes`, covers both.

For the first wish, `login_scopes` lists the scopes that the provider needs to issue a token whose `aud` claim is in the entry's `audiences` list. For the second, adding `offline_access` has the `ant` CLI renew the token. Without it, a developer runs `cma-server-admin login` again when the token expires.

```yaml
audiences: [api://cma-server]
login_client_id: 0oa1b2c3d4e5f6g7h8i9
login_scopes: [openid, cma-server.access, offline_access]
```

The identifier, client ID, and `cma-server.access` scope are sample values; the right scopes depend on the provider. The administrator restarts the servers after editing the settings file.